During testing of a collaborative whiteboard, a QA tester notices that slow strokes show up for other participants, while fast scribbling fills the log with send failures carrying the number 8. The app sends one message for every mouse movement through the Zoom Video SDK on Windows.

The app is running into the rate cap on the command channel, the SDK feature that exchanges custom data between participants. The channel is limited to 60 messages per second. According to the Windows command channel example in the partner-built Zoom plugin, part of Anthropic's knowledge-work-plugins repository, exceeding that limit causes Error 8 (Too Frequent).

The fix that the example gives is to add rate limiting to the sender. Its own approach enforces a minimum gap of 17 milliseconds between sends, roughly 60 per second, and sleeps for the remaining time whenever a send comes too early.